**EULER: Partner Program Management Through Claude**

EULER is a plugin listed in the Claude marketplace. It lets users manage their partner program and access their Partner Data Lake, the listing's name for the user's partner data, with Claude.

The marketplace listing says that the plugin gives instant actions and answers in four areas: deals, commissions, onboarding and partner performance. It adds the phrase "no dashboard required," presenting Claude as the place where the user asks a question or takes an action.

Partners themselves are also addressed. According to the listing, they can use EULER to register deals and to access live data across their pipeline, enablement, certifications, payouts and more. The description therefore covers two activities: managing a partner program, and taking part in one as a partner.

The plugin lists 24 tools. Seven of them, judged by their names, concern accounts and the partner directory:

- `list_accounts`
- `partner_directory_search`
- `partner_directory_manage`
- `partner_directory_profiles`
- `partners`
- `partner_access_diagnosis`
- `partner_artifacts`

Three of these seven share the prefix `partner_directory_` and end in `search`, `manage` and `profiles`. Two more begin with `partner_` but continue differently, as `partner_access_diagnosis` and `partner_artifacts`. The remaining two, `list_accounts` and `partners`, do not carry the `partner_` prefix. The other 17 tools on the EULER listing have names that refer to referrals, deals, charges, invoices, commissions, contacts, portal invitations, flows and quizzes.